The monitoring dashboard at a snow-plow dispatch service tracks disk, memory and uptime for the VM that exposes its route-planning server to Claude. Nothing on it tracks when the TLS file in `data/` runs out.

That gap needs closing. When you deploy an MCP tunnel (research preview on Claude Platform) with Docker Compose, monitoring the server certificate's expiry and renewing it in time is your responsibility.

With programmatic access, the setup component does the renewal when you run its command in `mcp-tunnel/`:

```bash
docker compose run --rm setup renew-cert --output=dir:/data
```

A deployment without programmatic access has no `setup` service. There you use `openssl` to sign a new server certificate with your existing CA and replace `data/tls.crt`; the CA registered in the Claude Console doesn't change. The reference `openssl` command signs with `-days 90`. Either way, the proxy container reloads the certificate automatically.